**What an embedded tool's text looks like**

Three lines of text stand in for the current-weather tool when "Tool search with embeddings", a Python recipe in the Claude Cookbook, prepares it for semantic search:

```
Tool: get_weather
Description: Get the current weather in a given location
Parameters: location (string): The city and state, e.g. San Francisco, CA, unit (string): The unit of temperature
```

The first line names the tool, the second describes it, and the third lists both parameters, `location` and `unit`, with their types and descriptions. This string comes from passing the `get_weather` definition to the recipe's conversion function, `tool_to_text`.